Because spiffe-helper replaces the token file before the JWT-SVID inside it expires, the reader of that file has to come back for the newer copy. The Anthropic Python SDK does this for Idira Secure Workload Access (SWA) workloads using Workload Identity Federation: whenever it needs another access token, it rereads the identity token from the path in `ANTHROPIC_IDENTITY_TOKEN_FILE`. The rule, organization, service account and workspace IDs arrive through `ANTHROPIC_FEDERATION_RULE_ID`, `ANTHROPIC_ORGANIZATION_ID`, `ANTHROPIC_SERVICE_ACCOUNT_ID`, and `ANTHROPIC_WORKSPACE_ID`. With those set, an argument-free constructor is enough:

```python
client = anthropic.Anthropic()
```